**The `issuer` value in authorization server metadata**

`issuer` is the field in OAuth authorization server metadata that gives the issuer URL. For an MCP (Model Context Protocol) server used as a Claude connector, it must match the issuer that really signs the tokens. A mismatch arises when a third-party identity provider issues the tokens while the metadata advertises some other issuer URL. Validation can then fail, and Claude reports "Authorization with the MCP server failed."